**Worked example: managing a recorded training session through the Zoom Meetings API**

A developer is building a small tool that manages the recording of a training meeting. She uses the partner-built Zoom plugin from anthropics/knowledge-work-plugins. The plugin's rest-api skill separates two resources: the Meetings reference file is for discovering endpoints and keeping an inventory, while the `../examples/` folder shows orchestration patterns and is not canonical for path names. She takes her paths from the reference. All of them fall under the Cloud Recording tag.

She starts with settings. Reading them has the operation ID `recordingSettingUpdate`, and updating them has `recordingSettingsUpdate`.

```
GET   /meetings/{meetingId}/recordings/settings
PATCH /meetings/{meetingId}/recordings/settings
```

Registration questions come next. GET reads the current questions and PATCH updates them.

```
GET   /meetings/{meetingId}/recordings/registrants/questions
PATCH /meetings/{meetingId}/recordings/registrants/questions
```

For the registrants themselves, POST creates a recording registrant, GET lists the registrants, and PUT on the `status` path updates a registrant's status.

```
POST /meetings/{meetingId}/recordings/registrants
GET  /meetings/{meetingId}/recordings/registrants
PUT  /meetings/{meetingId}/recordings/registrants/status
```

Her tool also displays the transcript, which it fetches with `GetMeetingTranscript`. A cleanup option uses `DeleteMeetingTranscript`, which deletes a meeting or webinar transcript.

```
GET    /meetings/{meetingId}/transcript
DELETE /meetings/{meetingId}/transcript
```

Finally she adds a reporting view. Two GET endpoints supply analytics for a meeting or webinar recording, one as a summary and one in detail.

```
GET /meetings/{meetingId}/recordings/analytics_summary
GET /meetings/{meetingId}/recordings/analytics_details
```